A portfolio analyst planning his week wants to know exactly what has to be on hand before asking Claude for the finished write-up on a new stock. For the initiating-coverage skill in Anthropic's financial-services repository, the final step, Task 5 (Report Assembly), requires four earlier work products. Task 1 supplies a company research document of 6,000-8,000 words. Task 2 supplies a financial model with all 6 tabs. Task 3 supplies a valuation analysis that includes a price target and a recommendation. Task 4 supplies a zip file of 25-35 charts. All four are required, since the report is assembled from them, so he schedules the research, model, valuation and charts first and leaves assembly for the end.